A build engineer at an online retailer wants Claude Code to run inside an automated pipeline, where nobody is present to sign in with a personal Google account.

The retailer uses Claude Models on Google Cloud (Anthropic managed), the Claude API that Anthropic operates and customers reach through their Google Cloud project. Besides Google account sign-in, Claude Code v2.1.307 or later can authenticate to it with a service account key file.

In the CI job or shell that launches Claude Code, she sets `GOOGLE_APPLICATION_CREDENTIALS` to the key file's path:

```bash
export GOOGLE_APPLICATION_CREDENTIALS=/path/to/key.json
```

The service account needs the `roles/claude.user` IAM role on the project. This route does not require the gcloud CLI. The job also needs the provider variables `CLAUDE_CODE_USE_ANTHROPIC_GOOGLE_CLOUD`, `ANTHROPIC_GOOGLE_CLOUD_PROJECT` and `ANTHROPIC_GOOGLE_CLOUD_WORKSPACE_ID`.